Marek writes alerting scripts for a shipping insurer. After checking a stored sign-in, he wants to log why the token renewal went wrong, but the error details are sometimes empty and he does not know when to expect them.

In the beta Claude API, `BetaManagedAgentsRefreshObject` gives the outcome of a refresh-token exchange attempted during vault credential validation. Its `status` takes one of four values:

```
"succeeded" or "failed" or "connect_error" or "no_refresh_token"
```

Its `http_response` field is a `BetaManagedAgentsRefreshHTTPResponse` or null. It holds the captured HTTP error response from the token endpoint and is populated only when `status` is `failed`. That explains the empty results. Marek reads `http_response` only for `failed`, and for `succeeded`, `connect_error` and `no_refresh_token` he logs the status value alone.